Platform support for Claude's web search tool, which brings live web content and citations into answers, falls into two groups. The first group is the Claude API, Claude Platform on AWS and Claude Models on Google Cloud (Anthropic managed), where search is offered in the Messages API and in Managed Agents. The second is Claude Models on Google Cloud (Google managed), Microsoft Foundry (hosted on Azure) and Microsoft Foundry (hosted on Anthropic), where only the Messages API is listed. Every model can use the tool. The Google-managed and Azure-hosted offerings are limited to `web_search_20250305`.